**Restoring files with one shell line**

On call late at night, Rafael finds that an agent's edits broke a deployment template. The agent ran through the Claude Agent SDK with file checkpointing on, and its log holds two values: the session ID and the checkpoint UUID, which is the UUID of the user message that started the turn. He'd prefer not to write a script just to undo the edits.

The Claude Code CLI can perform the rewind directly:

```bash
CLAUDE_CODE_ENABLE_SDK_FILE_CHECKPOINTING=true claude -p --resume <session-id> --rewind-files <checkpoint-uuid>
```

`--resume` takes the session that created the checkpoint, and `--rewind-files` takes the restore point. The environment variable at the front is essential, because the bare CLI never sets it; without it the command fails with "File rewinding is not enabled". The rewind restores files on disk and leaves the conversation history intact.